A single-turn output of up to 300k tokens from Claude Opus 4.6 or Claude Sonnet 4.6 became reachable on March 30, 2026, when Anthropic raised the `max_tokens` ceiling. The increase was announced for the Message Batches API, so a large code generation task, a long document or a big structured data output would be submitted there. The beta header that unlocked the longer output was `output-300k-2026-03-24`.